**Getting back to a session's artifacts**

After closing the browser page for an artifact (a live claude.ai page published by Claude Code), you can bring back the session's latest one with a single shortcut, `Ctrl+]`. To see what the session has published so far, look under the prompt, where a small indicator gives the name of the artifact or, with more than one, their number. That indicator is the `⧉` pill, and a click on it in fullscreen mode brings up the `/artifacts` list.